Idle compaction is a terminal feature added in version 2.1.299 of Claude Code, Anthropic's agentic coding tool. It acts on conversations of 200K tokens or more. When such a conversation has sat idle for about 54 minutes, Claude Code compacts it before its one-hour prompt cache expires. The next message the user sends then does not have to reprocess the whole conversation.